**Q: What do I need before I can call `/v1/organizations/analytics/usage_report`? Will any Claude API key work?**

No, two conditions apply. First, your organization has to be on a Claude Enterprise plan, because `GET /v1/organizations/analytics/usage_report` (Get Token Usage Over Time) is available to organizations on that plan. Second, the API key that you send must have the `read:analytics` scope. Check both the plan and the key's scope before you write any code against the endpoint.

This token usage report is one of the legacy Claude Enterprise usage and cost reports. For a new integration, Anthropic points you to `GET /v1/organizations/analytics/usage` in the Usage and Cost Analytics API.